After a service account is successfully added to a workspace with `POST /v1/organizations/workspaces/{workspace_id}/service_accounts`, the Claude API answers with status 200 and a JSON object for the membership. An example response carries six fields: `service_account_id`, `workspace_id`, `workspace_role`, `created_by_actor_id`, the boolean `implicit`, and `type`, whose value is `"service_account_workspace_member"`. The object's name in the API is `ServiceAccountWorkspaceMember`.